A solo developer inherited a museum ticketing helper that calls an older Claude Opus model on Claude Platform on AWS. Her plan was to search the repository by hand for every model reference and edit them one at a time over a weekend. Claude Code can do the migration instead. With the project open in Claude Code, she enters this command:

```text
/claude-api migrate this project to the latest Claude Opus model
```

Claude Code then migrates the project's code to the newer model. Claude Platform on AWS uses the same model IDs as the first-party Claude API, such as `claude-opus-5-6` for Claude Opus 5.6, so no AWS-specific naming is involved. If her organization has a Zero Data Retention arrangement, she should check that it applies to Claude Opus 5.6 before calling that model.